**I'm brand new to Recruiter BFF and all I have is my resume. Which part of the plugin gets a job search going?**

That job belongs to job-search-setup, one of the skills in the Recruiter BFF plugin for Claude. As the plugin's listing describes it, the skill sets up your job search with your resume as the starting point, and it builds the searches that every other Recruiter BFF skill reuses. It's meant to be used when you say something like "set up my job search" or "help me start a job search."